Before a seasonal rush, a call center brings on a large group of agents. Kofi, the operations engineer, loops through the list, opening a Zoom account and booking a training call for each one as fast as his script can run. Partway through, Zoom starts turning requests away.

He is receiving 429 Rate Limit errors. The Zoom plugin's "User and Meeting Creation Chain" guide says a 429 from the Zoom REST API means too many requests were sent. It recommends exponential backoff, which means waiting longer after each failed attempt, together with batching operations.

The guide's `createMeetingForUser` function detects the status and throws:

```javascript
if (error.response?.status === 429) {
  throw new Error('Rate limit exceeded. Try again later.');
}
```

That function does not retry, so Kofi adds the backoff and the batching in his own code.